`<footer class="page-footer">` closes every artifact, meaning every HTML page a skill produces, in Anthropic's small-business plugin. The plugin's `artifact-style.md` describes it as quiet and small, set at the `--text-xs` size and colored with the `--line` token. Its text reads "Generated by", then a name in bold, then "— Small Business". The sample uses "Cash Flow Snapshot" as the name:

```html
<footer class="page-footer">Generated by <strong>Cash Flow Snapshot</strong> — Small Business</footer>
```